What happens when a Claude prompt ends in a block that is ineligible as a cache breakpoint target, and the request only sets `cache_control` at the top level? The breakpoint goes to the closest earlier block that qualifies, and this happens silently. If the backward search turns up no qualifying block, caching is skipped for that request. This backward walk belongs to automatic caching, the Messages API mode in which the system chooses the breakpoint.